Claude returns a synthetic test case as one tagged block per template variable, grouped inside `<variables>` tags. To turn that text into usable values, the Claude Cookbook's Python recipe for synthetic test data first slices the response so that everything before `<variables>` is skipped. It then matches each variable's own tags, such as `<QUESTION>` and `</QUESTION>`, within the slice. In this call, `var` is the variable name and `result` is the response text:

```python
var_match = re.search(f"<{var}>(.*?)</{var}>", result[result.index("<variables>") :], re.DOTALL)
```

A successful match is saved as `var_match.group(1).strip()` in the dictionary `extracted_variables`.